**Somebody told me Fable and Mythos models can't do structured outputs on Claude Platform. True?**

That's mistaken. Seven models from those two families support structured outputs, which make Claude's responses follow a schema so your code can parse them.

On the Fable side, the supported IDs are `claude-fable-5-2`, `claude-fable-5-1` and `claude-fable-5`. On the Mythos side, they are `claude-mythos-5-2`, `claude-mythos-5-1`, `claude-mythos-5` and `claude-mythos-preview`.

To request JSON outputs, send your schema in `output_config.format` with `type: "json_schema"` and read the JSON from the text content block of the response. Various Opus, Sonnet and Haiku models, such as `claude-opus-5-6`, `claude-sonnet-5-6` and `claude-haiku-5-5`, are supported as well.